**We turned on the new projects experience. Which APIs can see those projects?**

*Claude Enterprise admin here. Last I checked our scripts only knew about classic projects.*

Two APIs added coverage on November 30, 2026, in beta for Claude Enterprise organizations.

The Claude Enterprise Analytics API began reporting daily usage of the new projects experience at its own path:

```
GET /v1/organizations/analytics/projects
```

The classic project usage endpoint reports classic projects only, so a script that calls just that endpoint won't see the new ones.

The Compliance API took a different approach: its project endpoints started returning the new projects. You can recognize them by two markers, an ID that starts with `chan_` and `is_coordinated` set to `true`. Its remote session endpoints return those projects' sessions as well.